**Is there a Code w/ Claude 2026 session about how to split up an agent whose prompt has gotten too big?**

Yes. Code w/ Claude 2026 includes a session titled "Tool, skill, or subagent? Decomposing an agent that outgrew its prompt." Its central question is where a given piece of an agent's logic should live: in a tool, in a skill, or in a subagent. The description opens with exactly that question, "When does logic belong in a tool, a skill, or a subagent?", and the title names the situation it starts from, an agent that has grown past what its prompt can hold. The session is meant to give attendees a decision framework for choosing among those three options.